**Any gotcha when running tool-result clearing and the memory tool together on the Claude API?**

One important one: exclude the memory tool from clearing. Tool-result clearing drops old tool results from the context window, and the agent's memory reads and writes are tool calls too. Setting `exclude_tools: ["memory"]` on the clearing edit prevents them from being cleared. Without it, the agent could lose track of what it just saved. Anthropic's guidance for the memory tool explicitly recommends this setting when the two are layered.

Here is the edit in Python, placed in the `edits` list of `context_management`. The numeric values are for demonstration only:

```python
{
    "type": "clear_tool_uses_20250919",
    "trigger": {"type": "input_tokens", "value": 200_000},
    "keep": {"type": "tool_uses", "value": 6},
    "exclude_tools": ["memory"],
}
```